Claude Ship is Anthropic's set of pull request tools for GitHub repositories. Anthropic announced on November 23, 2026 that it was available in beta, for organizations on Team and Enterprise plans. The release brought together Code Review, which was already generally available, with two new agents in public beta named PR Steward and Claude Approvals.